A browser window opens when you sign in to Claude Platform from the terminal. On a first sign-in there are up to two choices, in order: an organization, which applies only to people who are members of several, and then a workspace. The command in Anthropic's `ant` CLI that starts this browser-based flow is:

```bash
ant auth login
```